An accountant's assistant agent is about to gain memory tools, and the consultant setting it up, Marguerite, wants to know what happens if she specifies no shared settings. Will the tools work, and will calls wait for confirmation?

In the Anthropic Terraform provider's `anthropic_beta_bedrock_agent` resource, a Managed Agents agent on Amazon Bedrock, the shared settings live in `tools.memory_toolset_20261030.default_config`, which applies to all tools in the memory set. Its defaults are `enabled` true and `permission_policy` `always_allow`. To require confirmation instead, she sets the policy herself:

```terraform
tools = [{
  memory_toolset_20261030 = {
    default_config = { permission_policy = { always_ask = {} } }
  }
}]
```

One warning applies afterward. Removing `default_config` from the configuration keeps the current value, so deleting the block does not by itself restore the defaults. Editing or moving the list entry can reset it.